How many rounds of lookups will a question need? Tomás, who writes a research helper for a newsroom, hard-coded exactly two, and he would rather let the response tell his program when the work is finished.

Responses from the Claude API carry a `stop_reason` field that does this job. The Claude Cookbook's multi-tool loop with extended thinking, written for Claude Sonnet 5.5 with the Anthropic Python SDK, keeps running tools and sending follow-up requests while the value is `tool_use`. A response with any other stop reason is treated as the final answer. In the example run, one iteration was enough and the final response had the stop reason `end_turn`. Here `run_all_tools` stands for Tomás's function that returns the list of `tool_result` blocks:

```python
while response.stop_reason == "tool_use":
    full_conversation.append({"role": "assistant", "content": response.content})
    full_conversation.append({"role": "user", "content": run_all_tools(response)})
    response = client.messages.create(
        model="claude-sonnet-5-5",
        max_tokens=16000,
        thinking={"type": "adaptive", "display": "summarized"},
        output_config={"effort": "xhigh"},
        tools=tools,
        messages=full_conversation,
    )
```